Two marketers at the same agency compare notes and find their Claude spending caps differ, though nobody remembers setting either one by hand. Their administrator, Ruth, needs to explain where each number comes from.

In a Claude Enterprise organization, each member's usage credit spending is capped by an effective spend limit. A member with no per-user override inherits the limit of their seat tier, their group (if the organization uses group-based limits) or the organization-wide default.

The Claude Enterprise Admin API, in public beta for Enterprise plans with usage credits enabled, shows the result:

```
GET /v1/organizations/spend_limits/effective
```

The response lists every current member with their resolved effective limit, a `source` field saying where that limit was resolved from, and their period-to-date spend. Ruth can compare the two marketers' `source` values to see why the caps differ.